**Q: I want to see how Tesla, Ford and GM stack up operationally. I was going to type "Pull all financial data for Tesla, Ford, and GM" into Claude. Will that do?**

It will probably bury you. That request could return thousands of data points, including metrics irrelevant to your comparison, and a focused analysis becomes difficult to carry out. Tell Claude which metrics you want, over what period and for what purpose:

"For Tesla (TSLA), Ford (F), and GM, retrieve only automotive revenue and gross margins for the last 4 quarters to compare operational efficiency."

Here the metrics are automotive revenue and gross margins, the period is the last 4 quarters, and the purpose is comparing operational efficiency. Claude retrieves only what the operational comparison needs.